**Handling huge downloads in a Claude Code cloud environment**

*My project needs some very large downloads, and they blow the time limit when they're in the setup script. I can't drop them. Where else can they go?*

Move the largest downloads out of the setup script and into a SessionStart hook that launches them in the background. The setup script has a budget of roughly five minutes for building the environment cache, and taking the biggest downloads out helps it finish reliably within that time.

Launching them in the background is the important part of the hook approach: the Claude Code cloud session becomes usable while the downloads finish. Large Docker images, full dependency trees and model weights are typical heavy steps that push a script over the limit.